**`APIError` from `sessions.events.send` (Managed Agents, Python)**

`APIError` raised by the beta `sessions.events.send` call is sorted by status in the Claude Managed Agents reference custom tool loop for Python (3.11+, `anthropic` 2.19.0+). A 401 or 403 propagates. Any other status under 500, apart from 408, 409 and 429, drops the event. The rest are retried every 10 seconds until the send goes through, with a missing status code counted as 500.

```python
async def send(event) -> None:
    while True:
        try:
            await sessions.events.send(session.id, events=[event])
            return
        except APIError as error:
            status = getattr(error, "status_code", None) or 500
            if status in (401, 403):
                raise
            if status < 500 and status not in (408, 409, 429):
                return
            await asyncio.sleep(10)
```